**Recipe: a library opening-hours tool for Claude, end to end in Python**

This script uses the Python SDK to let Claude answer questions about branch hours. `get_branch_hours` is a client tool, a function that executes in your application, so the exchange needs two Messages API requests with your lookup between them.

```python
import anthropic

client = anthropic.Anthropic()
tools = [
    {
        "name": "get_branch_hours",
        "description": "Get today's opening hours for a library branch.",
        "input_schema": {
            "type": "object",
            "properties": {
                "branch": {"type": "string", "description": "Branch name, e.g. Riverside"}
            },
            "required": ["branch"],
        },
    }
]
choice = {"type": "auto", "disable_parallel_tool_use": True}
messages = [{"role": "user", "content": "When does Riverside close today?"}]

response = client.messages.create(
    model="claude-opus-5-6", max_tokens=1024,
    tools=tools, tool_choice=choice, messages=messages,
)
tool_use = next(block for block in response.content if block.type == "tool_use")

hours = "Open 9 am to 6 pm"  # replace with your lookup
messages += [
    {"role": "assistant", "content": response.content},
    {"role": "user", "content": [
        {"type": "tool_result", "tool_use_id": tool_use.id, "content": hours}
    ]},
]
followup = client.messages.create(
    model="claude-opus-5-6", max_tokens=1024,
    tools=tools, tool_choice=choice, messages=messages,
)
print(next(block for block in followup.content if block.type == "text").text)
```

**Describe the arguments.** The `input_schema` is an object whose `properties` give every argument a `type` and a `description`. `required` lists `branch`.

**Ask once.** The first request introduces the tool and yields a `tool_use` block. The script picks out a single block, so `disable_parallel_tool_use` asks for at most one call per turn. Claude responses can otherwise call several tools together.

**Do the work.** Your code finds the hours.

**Ask again.** The second request sends three messages: the patron's question, Claude's reply as an `assistant` turn, and a `user` turn with the `tool_result`. It reuses `tools` and `choice` unchanged, and the answer is the `text` of the first text block in `followup.content`.